Oskar installed Claude for Desktop after a coworker showed him her custom tools appearing in the app. On his own machine those controls are nowhere to be seen, and he suspects a broken install.

The interface elements for the Model Context Protocol (MCP) appear in Claude for Desktop only when at least one MCP server is properly configured. Oskar hasn't added one, so nothing shows. Servers are listed under the `mcpServers` key of `claude_desktop_config.json`. For the C# weather server from the MCP tutorial, on macOS or Linux, the file looks like this:

```json
{
  "mcpServers": {
    "weather": {
      "command": "dotnet",
      "args": ["run", "--project", "/ABSOLUTE/PATH/TO/PROJECT", "--no-build"]
    }
  }
}
```

He fills in his real project path, saves, and restarts the app. Should the MCP elements still be absent, the entry under `mcpServers` is the place to recheck, since a server has to be configured properly to count.